**Q: If a client raises something outside the area we're interviewing on, I figure the client-intake skill leaves it out of the write-up or refers it on by itself. True?**

Neither. The `/legal-clinic:client-intake` skill in Anthropic's legal-clinic plugin (anthropics/claude-for-legal) tells Claude to note every cross-practice-area issue in the case summary. A cross-area issue is a legal problem outside the area the intake began in, such as immigration status coming up in a housing intake. It is recorded because the student should see it.

What happens afterward is not Claude's decision. The clinic may handle the issue, refer it, or do both, and the skill says that choice is the professor's call.